**Q: Experienced QuickBooks user here. My understanding is that growth-pulse skips the P&L summary for expenses and margin and adds up the rows itself. True?**

True. The growth-pulse skill in Anthropic's Small Business plugin tells Claude not to read expenses or margin from the QuickBooks P&L (profit and loss) summary. The instruction is to total the rows instead. For this rule, the skill cites Trap 2 in the plugin's shared file `../../shared/quickbooks-report-traps.md`. It appears in the skill's "What not to do" list, next to its warnings about invented attribution and double-counting.